**The `employment-legal` persistent data path**

`~/.claude/plugins/config/claude-for-legal/employment-legal/` is the directory where the `employment-legal` plugin, from Anthropic's anthropics/claude-for-legal repository, writes its leave register, investigation logs and expansion trackers. The path is version-independent and survives plugin updates. The plugin's README warns that these files contain privileged and sensitive personnel information, and it tells users to make sure the directory is backed up and access-controlled.